A researcher who only wants background on similar trials and FDA guidance needs less than one who wants a finished protocol document. Anthropic's Life Sciences Marketplace for Claude Code covers both needs inside a single skill by letting the user pick how far the workflow goes. Stopping after Steps 0-1 is called Research Only Mode, and running all of Steps 0-5 is called Full Protocol Mode. These are the two modes of the clinical-trial-protocol-skill.